The head of a legal department is deciding which of her staff should try a new intellectual property tool.

The IP Counsel Plugin (`ip-legal`) in Anthropic's claude-for-legal repository names six roles. In-house IP counsel use it for enforcement decisions, clause review, portfolio oversight and freedom-to-operate (FTO) triage. IP paralegals or specialists handle portfolio and renewal tracking, clearance first passes and matter intake. Brand protection managers work on cease-and-desists, DMCA takedowns and watch-service follow-up. Legal ops staff managing an IP portfolio use the registration tracker, renewal deadlines and open source (OSS) compliance checks.

Two further roles complete the list. Trademark and copyright prosecutors use it for clearance, clause review and portfolio maintenance, but not patent claim drafting. Law firm IP associates get matter workspaces per client, clearance and FTO triage, and clause review. She can match each person's job to these workflows.